**Fountain's reported results with Claude**

Fountain, a platform for managing frontline workforces, achieved three workflow gains with Claude, according to Anthropic's case study on the company. Manual screening effort fell by 50%. Onboarding workflows saw time savings of 30–40%. Candidate conversion rates showed a 2x increase with AI-enabled workflows.